Reading Security posture results for many linked organizations takes one Compliance API call per organization, and those calls can be throttled even while the shared Compliance API limit has room, because the endpoint has its own lower limit. Exhausting either limit calls for the same reaction, which is to pause for the time in `retry-after`; `error.message` tells the two apart. The response in question is 429 `rate_limit_error`.